Three owners in a shared workspace compare notes on setting up Anthropic's Small Business plugin. A translator is chasing unpaid invoices, a candle maker keeps running out of stock for online orders, and a new tutor cannot say what her main problem is.

The connector priority matrix in the `smb-onboard` skill's checklist gives each headache two tool categories to link first and a prove-value recipe, the first real run. For cash flow or invoicing, the translator links an accounting ledger, then payments or point of sale, and runs `cash-flow-snapshot`. For selling online or stock, the candle maker links a storefront or point of sale that holds orders and stock, then an accounting ledger, and runs `inventory-planner`. An owner who is general or unsure, like the tutor, links mail first, then an accounting ledger, and also runs `cash-flow-snapshot`.